**I like tweaking our classifier prompt in lots of small PRs. A teammate says that's running up our Claude Approvals bill. Is he right?**

He is. After each merged edit to a custom classifier's `def.yml` or `prompt.md`, the classifier runs again at every open pull request's next evaluation, such as a push or a rerun. The changed definition ends the earlier answer, and each new run is billed to your organization's usage credits.

Several separate merges can therefore set off several rounds of runs across your open pull requests. To start fewer runs, gather your changes to `def.yml` and `prompt.md` into one pull request and merge them together. This applies to Claude Approvals in public beta, available to organizations on Team and Enterprise plans.